**Q: I write long prompts in Claude Code and want to pick my own key for starting a new line. Which action do I bind?**

Bind the action called `chat:newline`. A keybinding action is a named behavior that a key can be assigned to, and Claude Code 2.1.47, released on February 18, 2026, added this one to make multi-line input configurable. The name has to be written exactly, with the colon: `chat:newline`. If your installation doesn't recognize it, check the version first:

```bash
claude --version
```

Versions earlier than 2.1.47 predate the action, so you need that release or a later one to use it for multi-line prompts.